**A webhook shows "v1a failed" in the MCP Inspector's log, yet it wasn't rejected. Shouldn't a bad ed25519 signature block the delivery?**

No, the MCP Inspector web client never refuses an Events webhook delivery on its `v1a,` result. `v1a,` is the optional ed25519 signature that a server can add, with public keys published in its Server Card. Each delivery to the Inspector's receiver gets one of four badges in the Events tab's occurrence log: **v1a verified**, **v1a failed**, **v1a absent** or **v1a not checked**.

The badge is informational only. The authority stays with the `v1,` HMAC over the signing secret that the Inspector generates. Egress IP ranges from the card are treated similarly: the Inspector shows them but does not enforce them.